A finance analyst who scripts in Python needs one travel total per employee. The vendor's API, which he cannot modify, returns hundreds of records full of receipt links and approval chains, and Claude reads them all.

Programmatic tool calling (PTC) in the Claude API lets Claude write code that calls tools and trims their output in the code execution environment before it reaches the model's context window. In the Claude Cookbook's example of November 24, 2025, regular tool calling used 110,473 tokens on such a task. With PTC, `claude-sonnet-4-6` filtered and summed the records in code, counting only approved travel items:

```python
travel_total = sum(
    expense['amount']
    for expense in expenses
    if expense['category'] == 'travel' and expense['status'] == 'approved'
)
```

The setup uses the beta messages API with `advanced-tool-use-2025-11-20`, the `code_execution_20250825` tool, and `allowed_callers` set to `["code_execution_20250825"]` on tools that are safe for programmatic or repeated execution.